**Confirming coverage before a platform move**

*We're about to change which Claude model we call and where we call it from. How do I verify the new setup still gets Anthropic's watermark on its text? An explainer for my manager would be nice too.*

Two articles cover this. For the verification, open "How Claude marks AI-generated content" on support.claude.com, which lists the models and platforms that Anthropic's text watermark covers:

https://support.claude.com/en/articles/16266773-how-claude-marks-ai-generated-content

Look for both your new model and your new platform there, since the watermark is carried by text from supported Claude models.

Your manager will want the background piece, "How Claude's text watermark works," on anthropic.com:

https://www.anthropic.com/news/claude-text-watermark